The presence of a Slack guest in a channel is covered by a setting of its own in Claude Tag, which determines what Claude does there for as long as the guest is in the channel. Its three nested options are named `restrict`, `channel_only` and `allow`. Terraform configurations using Anthropic's public beta provider can read it from the `anthropic_beta_claude_tag_slack_channel` data source, where it is called `settings.guest_policy`.

```hcl
output "guest_restrict" {
  value = data.anthropic_beta_claude_tag_slack_channel.example.settings.guest_policy.restrict
}
```